**Do I need a separate client for Claude's threads resource?**

*I maintain our internal wrapper around the Claude API. Before I add message threads, I want to plan the routes: create thread, get thread, delete thread, and so on.*

You can skip those routes. Message threads, a beta feature that holds a conversation on the server briefly so later turns send only new messages, work through the Messages API. The applicable endpoint is `/v1/messages` with the `thread` parameter, and the response is the usual message. To start one, your wrapper adds the beta header `message-threads-2026-08-12` and this field to an ordinary request:

```json
"thread": {"type": "create"}
```

No API exists to list, read, or delete a thread. Keep `thread` out of token counting requests, which return a 400 error, and out of Message Batches items, which end with an `invalid_request_error`.